Mei is an account manager at a design agency. She works with a client in a Slack channel that both companies share, and when she mentions Claude there, she gets no answer, although it replies in the agency's internal channels.

The channel is a Slack Connect channel, meaning one shared with another company, and the Claude app for Claude Tag treats those differently. Claude answers in a Slack Connect channel only where it has been turned on, and the people who can turn it on are an Owner or a Claude Tag admin of the agency's Claude organization. Mei should ask one of them. Even after it is turned on, Claude works in that channel with limited access, so she shouldn't expect it to match what it does internally.